**Timeline: How JPMorganChase's Use of Claude Grew**

Anthropic wrote on November 9, 2026 that JPMorganChase's use of Claude had grown over the past year "from software engineering to cyber defense to tools for financial advisors." The entries below follow that order.

**Starting point: software engineering.** Engineering came first in Anthropic's sequence. As of the November article, teams were modernizing legacy systems. Engineers were also building agents of their own, among them agents for pull request review and self-healing agents, and they were sharing what works.

**Next: cyber defense.** JPMorganChase's security team used Anthropic's frontier models to find vulnerabilities and fix them faster. Anthropic first described this work in Project Glasswing.

**The month before the November 9, 2026 article: tools for advisors.** J.P. Morgan Asset Management announced a connector that brings 55ip's ActiveTax Technology® into Claude for Financial Advisors. The connector puts tax-aware portfolio transition analysis into advisors' daily work.

**November 9, 2026: a wider rollout.** Anthropic announced that JPMorganChase was rolling out Claude, including Claude Code, across the firm, and that it was going to more employees beyond engineers.

**Direction stated on that date.** Anthropic said that what JPMorganChase asks of it was shaping what it builds for other regulated institutions. It also said that it is building toward Claude working inside the controls of one of the world's largest financial institutions.